**`resumption_token_required` with a fallback credit token**

`resumption_token_required`, a 400 `invalid_request_error` code in Claude Platform's Resumable Messages beta, is returned when a request has a fallback credit token and no resumption token. The two tokens are different things. A fallback credit token comes from a request that didn't use Resumable Messages, so send its retry without `resumption` too.